`/request-status` is one of the commands in the Palmate plugin for Claude. It checks the status of the user's Palmate change requests, which are requests asking Palmate for a change to a bot or project. In the Claude marketplace listing, its description reads "Check the status of your Palmate change requests".

```
/request-status
```